`schedule` is an optional argument of the `anthropic_beta_deployment` resource in the Anthropic Terraform provider. It sets a recurring cron schedule, and when it is present the deployment, a configured instance of an agent, fires automatically. Whenever `schedule` is set, both the expression and the timezone are required.

```terraform
schedule = {
  cron = {
    expression = "0 9 * * 1-5"
    timezone   = "America/Los_Angeles"
  }
}
```